**How does optimistic locking work in a FHIR API?**

The fhir-developer skill in Anthropic's Claude for Healthcare plugin describes it as a conditional operation built on the If-Match header. The client includes the header with an ETag value:

```
If-Match: W/"1"
```

If that value doesn't match, the server returns `412 Precondition Failed`. The value has the same form as the `ETag` header that the skill tells servers to return, `W/"{versionId}"`, so `W/"1"` corresponds to a version id of 1. The skill also flags one error to avoid here: answering an ETag mismatch with 400. If-Match failures call for 412.